**What an npm source for a Claude Code plugin has to name**

A Claude Code plugin can come from npm, and in that case one requirement applies to its source: it must identify a registry package. If you are setting up an npm source for a plugin, give it the name of a registry package. A source that fails this requirement leads Claude Code to report the error `An npm plugin source must name a registry package`.